**A coworker described the Memory tool on Claude Platform as one big text blob that Claude appends to. Is that how it's organized?**

That picture leaves out the structure. The Memory tool works through commands and a directory structure, so it is not organized as a single blob. When you integrate it, those are the two things to understand first: which commands the tool has, and how the directory structure is laid out. You also don't need to work out an approach from nothing, because implementation patterns for the Memory tool are documented on Claude Platform. Compare your planned integration with those patterns before you write the code, and share them with your coworker.